While tidying the logs of a bulk Claude job, a platform administrator named Gwen finds a long string starting with `msgbatch_` and, further down, a web address containing the same string. She wants to label both correctly on the team's dashboard.

Both come from the Message Batches API, which processes Messages requests asynchronously. In the output of the Claude Cookbook batch processing example (October 8, 2024), the batch's ID began with `msgbatch_`. Once the batch had ended, its `results_url` field took the form `https://api.anthropic.com/v1/messages/batches/{batch_id}/results`. The recorded values were:

```
id='msgbatch_01GgqTz9XzriGNHzTSGZsJJ8'
results_url='https://api.anthropic.com/v1/messages/batches/msgbatch_01GgqTz9XzriGNHzTSGZsJJ8/results'
```

While that batch was still `in_progress`, `results_url` was `None`. These fields appeared on the object returned by `client.beta.messages.batches.retrieve(batch_id)` in the Anthropic Python SDK. The example itself read the answers through `client.beta.messages.batches.results(batch_id)`.